Kwame sells phone accessories online. Last month 7 of his 1,000 transactions were disputed, and fewer customers came back to buy again. He asks how serious each problem is. The growth-pulse skill in Anthropic's small-business plugin includes both measures in its customer sentiment view.

Disputes and chargebacks are green under 0.5% of transactions, yellow at 0.5% to 1%, and red above 1%. Kwame's 0.7% is yellow. Repeat purchase rate has only two levels in the skill's thresholds file: green when flat or improving, and red when down more than 10% versus the prior period. No yellow level is listed for it. If his repeat rate fell 15%, it would be red. All of these are small-business defaults that should be tuned to the owner's actual targets.